A chemistry study app occasionally gets a declined request from Claude, and students see a dead end. The developer also has only scattered print statements for following a request through the system. Calls go through Claude Models on Google Cloud (Anthropic managed), the Anthropic-run Claude API behind a Google Cloud project.

For declined requests, this offering supports classifier refusals and streaming refusals. The fallback features tied to classifier refusals are in beta: client-side fallback, server-side fallback and fallback credit. For following requests, OpenTelemetry is supported with both API tracing and SDK tracing, and SDK middleware is available; these have no beta label.

Enterprise Frontier Safeguards, including the variant for customer traffic, and the Safety Cases API are offered in beta as well. The **Availability** section on each feature's page lists the models that support it.